**Confining page traffic to named hosts**

Admins of Claude Desktop on third-party (3P) can restrict where built-in browser pages fetch resources and where their scripts send data by naming the hosts. Naming a host always gives Claude's shell commands and Web Fetch access to it. With the `allow` site policy, or with `block` before version 20.12914.0, the list narrows the sites Claude can open as well. With `block` from 20.12914.0 on, allowed sites remain reachable for both loading and sending. Some script connections go unchecked, so a firewall or proxy rule is also needed. The key is `allowedEgressHosts`, or `coworkEgressAllowedHosts` before 19.28495.0 and on a Claude apps gateway.